**`mail.username` and `CMA_MAIL__PASSWORD` on a self-hosted Managed Agents server**

`mail.username` is a setting and `CMA_MAIL__PASSWORD` is an environment variable; together they hold the mail sign-in that a self-hosted Claude Managed Agents server uses for risk detection email. Either both are set or neither is.

* `mail.username is set and the mail password is not`: set `CMA_MAIL__PASSWORD`, or remove `mail.username`.
* `the CMA_MAIL__PASSWORD environment variable is set and mail.username is not`: set `mail.username`, or remove the variable.

Restart the server after either fix.